`.claude-plugin/marketplace.json` is the file that defines an author's own Claude Code plugin marketplace. It lists the author's plugin and is added to a git repository. As soon as the file is in the repository, the plugin counts as published, and there is no submission form to fill in. The author chooses where the file lives: either in the repository that holds the plugin itself, or in a separate repository.